# Packages and files in Claude Science SSH chats

When a machine is connected to Claude Science over SSH from the Claude desktop app, two kinds of content collect on it: work files, and the Python and R packages that analysis code depends on. Claude Science treats them differently.

**Shared environments.** A package environment is the set of installed packages that a chat's code uses. From desktop app version 19.28495, new chats that run sandboxed code on the same machine share their package environments. There are two exceptions: machines that use Slurm, and machines with a network home folder.

**Cleanup when environments are separate.** If SSH chats don't share environments, starting a chat can remove the Python and R packages of inactive chats to free disk space. Work files are left in place. When you go back to a chat that lost its packages, Claude installs them again, but it doesn't restore packages that were added with shell commands.

The cleanup matters most for programs that outlive the conversation. Suppose you left a model fit running in `tmux` and it relies on one chat's packages. Starting another chat can delete those packages and break the program. Ask Claude to create a separate environment for a long-running program before you launch it.

**Moving files.** With version 19.9903 or later, Claude can export an analysis and can copy files between the connected machine and the chat. It can also copy large files from the machine into a folder that you've added from your own computer.